Dr. Okafor, a postdoctoral ecologist, has a funding application due in three weeks. She must show reviewers what has already been studied in her area and what nobody has yet addressed.

Anthropic listed research among the popular uses of Claude with web search, the feature through which Claude searches the internet. Its March 2025 announcement said researchers can build stronger grant proposals and literature reviews with it. Anthropic named three means: searching across primary sources on the web, spotting emerging trends, and identifying gaps in the current literature. Each corresponds to something Dr. Okafor needs. Primary sources feed the review of prior work, emerging trends show where the field is moving, and gaps give her proposal its justification.